**Planning next year's Claude budget**

Marisa runs finance operations at a logistics company and must recommend how much to invest in Claude next year. She has been emailing department heads to ask how their teams use it. A sales director has also asked whether usage numbers could feed into his staff's annual reviews.

For Marisa's question, smart reports fit. Available on Claude Enterprise plans, they show how an organization uses Claude, and their purpose is to help it understand adoption and plan its investment. They are found under **Analytics > Smart reports**.

The sales director's request is a different matter. Smart reports aren't designed for evaluating individual performance or making employment decisions, and they should not be used that way. Marisa can base her budget recommendation on them, but they stay out of staff reviews.